An administrator changes a setting after a scheduled job has fetched Security posture results, then opens the Security posture page and sees a figure that differs from the job's. A mismatch can also arise with no change, when a setting cannot be read on just one side. Both outcomes follow from re-evaluation: every page load evaluates all controls again, and so does every Compliance API call to `GET /v1/compliance/organizations/{organization_id}/security_posture`.